Once a year, a researcher following Anthropic's problem selection workflow steps back from routine updates. Old project documents are archived and lessons learned are extracted. The workflow as a whole is reviewed, and possible new projects are considered by running Skill 1, the ideation stage, afresh. This yearly routine is the annual tier of the Living Documents Protocol in Skill 9, the Meta-Framework of the scientific-problem-selection skill in the bio-research plugin (knowledge-work-plugins repository).